When a Claude Enterprise organization's AI security server keeps failing through its own fault, Inference hooks quit calling it. Every request that would have been inspected is then treated according to the **Failure handling** setting, with no verdict sought. For an organization that picked **Block the request**, the result is that its users are blocked for as long as this state lasts. The mechanism behind the cutoff is the Inference hooks circuit breaker, and the blocking ends only when it resets.